A `jti_reused` rejection in Workload Identity Federation, which exchanges identity provider JWTs for Claude API access tokens, can follow a process restart. By default an identity token with a `jti` claim may be exchanged once, so a restarted process that presents a JWT it exchanged before the restart is refused. An Anthropic SDK refresh that rereads `ANTHROPIC_IDENTITY_TOKEN_FILE` before the token in it has rotated fails in the same way.